# FAQ: the `/v1/messages/count_tokens` endpoint, its scope and its data handling

**What does `/v1/messages/count_tokens` do?**
It is the Claude Platform endpoint for token counting. You give it the same structured inputs that you would use to create a message, such as system prompts, tools, images and PDFs, and it returns the total number of input tokens before any request to generate a reply is sent. The figure is an estimate and may be off by a small amount from what message creation uses.

**Which API is it offered for?**
Token counting accompanies the Messages API, the API used to create messages with Claude.

**Can I use it in Managed Agents?**
No. Managed Agents has no token counting support.

**Is the endpoint eligible for zero data retention?**
Yes. Zero data retention, abbreviated ZDR, is one of two data-handling categories for which token counting has a stated status, and its status is eligible. The eligibility has a condition: restrictions apply to Covered Models, so check whether your model is a Covered Model before assuming the eligibility holds in full.

**What about HIPAA?**
Token counting is also eligible for HIPAA readiness.

**Which endpoint do those two statuses describe?**
Both the ZDR status and the HIPAA status apply to `/v1/messages/count_tokens`.

**Does it accept everything that the Messages API accepts?**
A few inputs cause an `invalid_request_error`: server tools other than the advisor tool (for example web search, web fetch, code execution and tool search), the MCP connector, and `image` or `document` blocks with a `url` or `file` source. Images and PDFs can be counted when sent as base64.